`/logout` typed in a Claude Code background session had no effect before version 2.1.323 (November 12, 2026). That release made it behave as it does in a terminal. It signs out every session on the computer, deletes stored MCP (Model Context Protocol) logins and plugin secrets, and ends the session. The sign-out is therefore not confined to the background session where the command was entered.